**I signed in to Claude for Excel with my own Claude account and never got a "copy this code back" page. A coworker on Vertex AI gets one. Did I skip a step?**

You didn't. Claude account sign-in in the Claude Office add-ins involves no redirect, because it uses the OAuth 2.0 device authorization grant (RFC 8628). The add-in asks `claude.ai` for a one-time sign-in code, displays it in the task pane, and sends you to `claude.ai` in your browser. It waits for you to approve the sign-in there, then gets its access and refresh tokens straight from the `claude.ai` token endpoint.

No authorization code or token travels through `pivot.claude.ai` during this sign-in, so you have nothing to paste. Your coworker's Google sign-in for Vertex AI uses a redirect-based flow, which is why that page appears.